Thinking blocks, the response blocks from Claude's reasoning, go back to the Claude API exactly as they were received. This applies even to empty ones, which have no text but still hold a signature, an encrypted copy of the full thinking. When a request returns tool results to Claude, including the thinking blocks is required. An empty block looks like this:

```json
{
  "type": "thinking",
  "thinking": "",
  "signature": "EosnCkYICxIMMb3LzNrMu..."
}
```